**Q: How locked in are we to whichever Cloud Storage bucket we pick for Enterprise Frontier Safeguards?**

Quite firmly. With Enterprise Frontier Safeguards (EFS, in beta) on Claude Models on Google Cloud (Anthropic managed), the bucket becomes tied to your organization as soon as a workspace uses it. Treat that tie as permanent. From that point you also can't delete the bucket's storage destination in the Claude Console. Moving to another bucket starts with asking your Anthropic account team.

For customer-owned storage on Google Cloud Storage, set up a new bucket that serves this one organization alone. If this organization already has a bucket, you can use that one instead of creating another.